# The body of a Claude Messages request on Microsoft Foundry and Google Cloud (Google managed)

Anthropic's Claude Messages API examples for Microsoft Foundry and for the Google-managed route on Google Cloud use different URLs and credentials, yet most of their JSON is identical. Both set `max_tokens` and supply `messages`, the list of conversation turns. Both turn streaming off with `"stream": false`, pass `system` as an array of text blocks, set `"thinking": {"type": "adaptive"}` and include a `tools` array.

A tool entry has two parts in these requests. The `name` identifies the tool, and the `input_schema` describes its input. The schema has `"type": "object"` and a `properties` map in which every property has its own `type` and `description`. A `required` list names the mandatory properties. Below, `location` is required and `unit` is not.

This is the full Foundry request for Claude Opus 5.5, sent with curl's `--max-time 600`, the same limit that the non-streaming Google-managed example sets:

```bash
curl https://$ANTHROPIC_FOUNDRY_RESOURCE.services.ai.azure.com/anthropic/v1/messages \
    -H 'Content-Type: application/json' \
    -H 'anthropic-version: 2026-10-21' \
    -H "api-key: $ANTHROPIC_FOUNDRY_API_KEY" \
    --max-time 600 \
    -d '{
          "max_tokens": 1024,
          "messages": [{"content": "Hello, world", "role": "user"}],
          "model": "claude-opus-5-5",
          "stream": false,
          "system": [{"text": "Today'\''s date is 2024-06-01.", "type": "text"}],
          "thinking": {"type": "adaptive"},
          "tools": [
            {
              "input_schema": {
                "type": "object",
                "properties": {
                  "location": {
                    "description": "The city and state, e.g. San Francisco, CA",
                    "type": "string"
                  },
                  "unit": {
                    "description": "Unit for the output - one of (celsius, fahrenheit)",
                    "type": "string"
                  }
                },
                "required": ["location"]
              },
              "name": "name"
            }
          ]
        }'
```

The Google-managed body differs in two fields: it omits `model` and adds `"anthropic_version": "2026-10-21"`.